An editor at a newsletter company clicks Approve before the Claude agent's draft goes to subscribers. The developer wiring up that button is unsure what to send first, and whether anything can go wrong while the editor reads.

With Claude Managed Agents, the mailing function is a custom tool, which the company's application runs. When its `agent.custom_tool_use` event shows `evaluated_permission` as `ask` and the editor approves, the order is:

1. Send the `user.tool_confirmation`.
2. Run the tool.
3. Send its `user.custom_tool_result`.

A client that does only this has a gap. An interrupt can close the call while the editor is still deciding, and the three steps would mail the draft anyway. For a client that real users depend on, add a wait between steps 1 and 2: run the tool only once the server echoes your `allow` on the stream.